During a drill, the team running a warehouse inventory chatbot switches off the encryption key attached to its Claude Platform workspace. Ten minutes later the chatbot is still answering, and an engineer suspects the switch did nothing.

This delay is expected with a customer-managed key (CMEK), the key in your own key management service that Anthropic uses to encrypt your data. On Claude Platform, once the key has taken effect on a workspace, requests to that workspace start failing up to an hour after you revoke or disable the key. Decryption follows a similar clock: within about an hour of the key being disabled, Anthropic can no longer decrypt the data it protects.

The drill should run for the full hour before anyone judges the result. To bring the chatbot back, the team re-enables the key or restores Anthropic's access to it.